Noor owns a flower shop and wants a lasting place to develop brand guidelines with Claude for a series of case study blogs. So far she has only used single chats and is unsure how to set up something more permanent.

She needs a Claude project, a self-contained workspace with its own chats, knowledge base and instructions. Creating one takes a few steps. Noor starts a new project and gives it a name. She then describes the project and what she hopes to achieve, for example: "I would like to make brand guidelines to write a series of case study blogs for my flower business." Finally she confirms the creation. A project also has a visibility setting: private is for personal use, and public is for team collaboration. Working alone, Noor chooses private. Sharing with teammates is available on Claude for Work (Team and Enterprise) plans.